The person who customizes the scopes of Claude Desktop's local Microsoft 365 connector may need a Microsoft Entra administrator to consent to them. One link covers every scope under **Access** in a single approval. It becomes visible after **Access** has been changed from the default scopes, either in the admin console or, starting with Claude Desktop 20.10192.0, in the in-app configuration window. The link is named **Approve in Microsoft Entra**, and clicking **Copy link** copies it for forwarding to the administrator.